When a firm pitches a new client, a written proposal can set out how the firm approaches investing, what allocation it proposes, what outcomes are expected and how its fees are structured. Producing professional proposals with those contents for prospective clients is a task that the Claude marketplace listing for the Meeting Prep Agent plugin assigns to the component named investment-proposal.